**We've used Airwallex for a while. Does its Claude plugin include anything for cards, or for sending someone a link to pay?**

It lists tools for both. On the card side, the Airwallex plugin's page in the Claude marketplace names three tools: `create_card`, `create_cardholder` and `activate_card`. Creating a card, creating a cardholder and activating a card are each listed as a tool of their own. For payment links, the Airwallex listing names `create_payment_link`. These four sit in the same tool list as the plugin's billing, beneficiary and balance tools.